Benchling, an R&D platform for biotech, selected Claude in Amazon Bedrock after evaluating models on domain-specific benchmarks. Those benchmarks used real scientific data and workflows. According to Anthropic's case study on Benchling, Claude 3.7 Sonnet consistently outperformed the other models in that evaluation in three respects: accuracy, flexibility and comprehension of scientific content.